# Case Analysis: Maffeo's Three Requirements Applied to Gambit's Kitchen Device

Gambit Robotics views hardware as the next big wave for AI: as models get cheaper and more capable, the company reasons, the physical devices around them count for more. Co-founder Nicole Maffeo said that hardware operating in the real world needs a model able to do three things, and that this is where Claude stands out. Each requirement can be matched to behavior reported in Anthropic's case study of Gambit's cooking device, which does not name the Claude version involved.

**Reason under uncertainty.** Claude watches the stove through vision and thermal data and adjusts its guidance to what is actually happening. When the situation is unclear, it pauses or asks the cook instead of guessing.

**Maintain long-running context.** The whole session stays in context: the recipe, prior steps, elapsed time, user preferences and what just happened. If a cook swaps an ingredient, changes a doneness preference or goes out of order, Claude revises the plan without starting over.

**Communicate clearly with humans.** The device delivers its coaching while people cook, and tone was one of three factors, along with reasoning and context, that decided Gambit's choice of model.

One comparative measure accompanies these descriptions. Against the other models Gambit tested, Claude followed 10–15% more prompt rules while keeping response times fast. The case study links that result to more consistent output, less manual correction and fewer hallucinated steps.